REVIEW.md in anthropics/anthropic-sdk-python sets casing rules for new hand-written public names, parameters and options. In PascalCase and camelCase, an initialism must be in capitals unless it starts a camelCase name, and a product name that isn't an initialism must keep its capitals. The file's examples of correct case are:

```
APIKey
UserID
GitLab
```

A word in the wrong case is reported as Important, unless the name overrides or implements an existing one or is the same option on another client.